"Choosing a Claude model and effort level in Claude Code" is an article by Lydia Hallie, published on claude.com on July 7, 2026. Its subject is a pair of Claude Code settings that both appear to "make the answer better." One is the model setting, which picks the Claude model that handles a request. The other is the effort level, which governs how much work Claude does on that request. The article explains how each setting works and when to change one or the other.